**The 0–5 network quality scale in the Zoom Video SDK for Web**

A level of 2 or lower is the threshold at which the Zoom plugin's example for the Zoom Video SDK for Web warns about the network. On the SDK's 0–5 scale, 5 means excellent, 1 means bad and 0 means unknown, so the test `level <= 2` also covers the unknown value. Each reading names a participant through `userId` and a direction through `type`, either 'downlink' or 'uplink'. Readings arrive in the payload of the `network-quality-change` event.

```javascript
client.on('network-quality-change', (payload) => {
  if (payload.level <= 2) {
    showNetworkWarning(payload.userId, payload.type);
  }
});
```